Rust programs can reach the Claude API through an async client whose requests and errors are typed. That client is Anthropic's Rust SDK, still in beta, published on crates.io as `anthropic` at version `0.5.0`. In Go, context-based cancellation and functional options characterize Anthropic's official SDK. The Go package path is `github.com/anthropics/anthropic-sdk-go/v2`, and `2.27.0` is the newest release.